**Costing an overnight batch job that also uses prompt caching**

Base input and output prices are not enough to budget a nightly workload that runs through the Batch API and relies on prompt caching. The estimate also needs the batch discount and the caching rates for the chosen Claude model, and the cache read rate in particular varies by model. Anthropic lists both alongside the rest of its prices in one full list. A developer finds it at https://platform.claude.com/docs/en/about-claude/pricing, the Pricing page of the Claude Platform docs.